Telling apart a limit set on a Claude workspace from one handed down by its organization takes a request option and a response field. Without `include_inherited=true`, the workspace endpoint of the Rate Limits API omits inherited values, and everything returned is an override. With it, a limit value is tagged `{"type": "organization"}` if inherited or `{"type": "workspace"}` if stored on the workspace. That tag is the `source` field, present on every limit value from this endpoint.